**Q: I build my Claude system prompt from a Python `set` of category names plus a config dict. The contents never change, so the cache should always match, no?**

Equal contents aren't enough. Claude's prompt cache compares the exact bytes of the prefix, so the same data written out in a different order counts as a different prompt. Iterating over a `set` is non-deterministic serialization, and so is `json.dumps(d)` without `sort_keys=True`.

```python
import json

categories_text = ", ".join(sorted(categories))
config_text = json.dumps(config, sort_keys=True)
```

Sorting both makes the rendered text the same from request to request. Without it, one shifted byte invalidates the cache for every breakpoint from that position onward.